**DataCamp plugin: catalog access**

The DataCamp plugin for Claude gives an AI assistant direct access to DataCamp's full catalog, which its marketplace listing describes as courses, tutorials, projects, and exercises. Three ways of reaching that content are offered: searching by keyword, looking up any course or exercise by its ID, and retrieving summaries on demand. According to the listing, none of these catalog actions requires signing in.